**`ICustomizedUIMgrEvent`**

`ICustomizedUIMgrEvent` is the event interface of the Custom UI manager in the Zoom Meeting SDK for Windows. It has two destroy callbacks, `onVideoContainerDestroyed` and `onShareRenderDestroyed`. The partner-built Zoom plugin in anthropics/knowledge-work-plugins explains why they exist: the SDK may destroy containers on its own, for example when a meeting ends, and the callbacks give the app a place to null out its pointers. Registration for destroy notifications happens right after the manager is created:

```cpp
CreateCustomizedUIMgr(&pMgr);
pMgr->SetEvent(&listener);
```